Students in a chemistry-lab companion app needed serial dilutions and curve fits worked out exactly. The developer's workaround was to have Claude write a Python snippet, copy it to a spare virtual machine, run it there and feed the output back. Keeping that machine isolated took more effort than the feature itself.

Anthropic's code execution tool targeted this job. It launched in beta on May 22, 2025, as a tool that enabled Claude to run Python code in a secure, sandboxed environment. With it, the dilution script could run in that sandbox instead of on the spare machine.

That first beta was Python-only. On September 2, 2025, v2 of the code execution tool launched, also in beta, and replaced the original with Bash command execution and direct file manipulation, including writing code in other languages.